**A typo that breaks agent creation**

Say a developer declares a Model Context Protocol (MCP) server named `github` on a Claude Managed Agents (beta) agent, then writes `git-hub` in the toolset that should refer to it. The definition now breaks two rules at once: the server has no toolset referencing it, and the toolset points to a server nobody declared. The API rejects a definition with either fault. The fix is to make `mcp_server_name`, on the `mcp_toolset` entry in `tools`, equal the `name` in the `mcp_servers` entry that also carries `type` and `url`.